Halfway through a Claude Code conversation, Lena, a data engineer, realizes that the pipeline refactor she's about to request is risky. She wants it done on a separate copy of the code, but she doesn't want to quit and relaunch with different flags.

She can simply ask Claude to "work in a worktree." A git worktree is a separate working directory with its own files and branch, and Claude creates one mid-session using its `EnterWorktree` tool.

Later she wants to look at work in a different worktree. Once Claude is inside a worktree, it can move straight to another one under `.claude/worktrees/` by calling `EnterWorktree` with the target path. The worktree it leaves stays on disk untouched, so Lena's refactor remains where it was.